**What does "constrained product" mean in Anthropic's Cyber Verification Program?**

The term describes how much reach the customer has into the model. In the Cyber Verification Program (CVP), a constrained product is one that an organization built on Claude for defensive security work. Customers use what the organization built, but two things are closed to them: they can't direct the model, and they can't see its raw output. Both limits belong to the definition, so a product that lets customers steer the model or read its raw output falls outside it. Anthropic's Claude changelog gave this definition when it announced that CVP was accepting constrained product applications for Defense Access.